Will an hourly job in Claude Managed Agents (beta) that was paused for six hours fire six catch-up sessions on its return? It will not. A scheduled deployment, the object that launches agent sessions from a cron expression, never makes up occurrences that passed while it was paused. Its first scheduled session after the gap comes at the next occurrence on the schedule. The call that ends the pause, and also clears the deployment's `paused_reason` field, is `client.beta.deployments.unpause(id)`, or `POST /v1/deployments/{deployment_id}/unpause`.